**One of my Agent Skill scripts emits JSON. Should the instructions show what that JSON looks like?**

Anthropic's example does so for `analyze_form.py`. Its "Utility scripts" section gives each script a bolded name, a short purpose and a bash command, and this entry adds the output format: JSON keyed by field name, holding `type`, `x` and `y`.

````markdown
## Utility scripts

**analyze_form.py**: Extract all form fields from PDF

```bash
python scripts/analyze_form.py input.pdf > fields.json
```

Output format:
```json
{
  "field_name": {"type": "text", "x": 100, "y": 200},
  "signature": {"type": "sig", "x": 150, "y": 500}
}
```

**validate_boxes.py**: Check for overlapping bounding boxes

```bash
python scripts/validate_boxes.py fields.json
```
````

The `validate_boxes.py` entry follows the same name, purpose and command pattern, and it takes the `fields.json` file that the first script produced.